**A coworker said we should "package that as a Skill" for Claude. Package what, and into what?**

Your coworker means Agent Skills, which are modular capabilities that extend what Claude can do. One Skill bundles instructions, metadata, and optional resources such as scripts and templates. The resources can be left out, so a Skill doesn't need to ship any code. After the Skill is available in your environment, Claude uses it automatically when it is relevant to a request. For example, a Skill for weekly reports might hold instructions for writing the report, metadata that names and describes the Skill, and a report template. Agent Skills is a stable feature.